`Type.GetString()` is how a required one-value `Type` property is read in v13 of the Claude API C# SDK (API version `2026-10-21`). The result is compared with the string value, since the single-member enum from v12 is gone. Code that distinguishes the variants of a union should go on using `TryPick*`, `Switch`, and `Match`, none of which change.

```csharp
// Before
if (message.Type.Value() == BetaManagedAgentsAgentMessageEventType.AgentMessage) { }

// After
if (message.Type.GetString() == "agent.message") { }
```